# How a response ends in the Claude API's beta Message Batches endpoint

Each request sent to `POST /v1/messages/batches` (beta) holds Messages API parameters in `params`, and several of them determine when generation stops and what the response reports.

In the ordinary case the model completes its turn naturally and `stop_reason` is `"end_turn"`. A developer can add further stopping points through `stop_sequences`, an array of custom strings. When the model encounters one, `stop_reason` becomes `"stop_sequence"`, and a separate response field, `stop_sequence`, holds the string that matched.

A second boundary is `max_tokens`, and thinking tokens count toward it. The `thinking` parameter offers `{"type": "adaptive"}`, where Claude decides when and how much to think, and `{"type": "enabled"}`, the manual extended thinking mode, where the developer sets a `budget_tokens` of at least 1,024. The accepted `type` values and the effect of omitting `thinking` vary by model.

Time is the third boundary. `server_timeout_minutes` is an integer from 15 to 60, defaulting to 60, that states how many minutes the server works on the request. It is an upper bound and is not precise. A request still running at that point ends in a `timeout_error`.

The `resumption` parameter changes how interrupted responses look. Its default, `{"type": "disabled"}`, returns no token. Set to `{"type": "enabled"}`, a response that stops at `max_tokens`, the server timeout, `pause_turn` or a refusal leaves any incomplete block out of `content`, and `stop_details.resumption` reports whether a token continues the turn. A token issued after a refusal is for another model. With resumption enabled, a timed-out request ends with `stop_reason: "server_timeout"` in place of the error, unless it has no new output or the server cannot stop it cleanly.